**Q: We've been pulling Claude chat data through the Compliance API for a while. My understanding is that the Cowork and Claude Code coverage won't alter what we already get back. Do I have that right?**

Yes, you do. Anthropic described the new session endpoints, announced on August 11, 2026, as additive: "nothing changes about the data you already pull from the Compliance API today." What your team gains is the ability to retrieve session content and metadata from Claude Cowork and Claude Code. Compliance and security teams get that material through the same Compliance API interface they already use for Claude chats, so the two products join an interface you know while your existing chat data stays as it was.